**Do we have to recreate our "Engineering" group in every Claude organization?**

*And can we hide it from the admins of our other orgs?*

One group is enough. In centralized management, in beta on Enterprise plans, groups are collections of users who share the same roles, and they live at the parent organization, the level that represents your company. A single group can be given roles in any child organization. The admins of each child organization assign those roles inside their own organization.

Hiding the group isn't possible yet. Group availability, which will let you choose which child organizations can see and use each group, isn't available. Until it is, every Enterprise child organization admin can see every group under the parent.